**`bash` and read-only memory stores**

The `bash` tool can modify files in the directory of a read-only memory store inside a Claude Managed Agents (beta) self-hosted sandbox, because nothing blocks it locally. Those modifications stay local. They never sync to the store, and the next remote change overwrites them. This differs from `write` and `edit`, which refuse changes under a store attached with `access: "read_only"`.